**Creating a Skill on Claude Platform on AWS**

Chen is a cloud engineer at a logistics firm that reaches Claude through its Amazon setup. He copied an upload command from a friend whose company calls Anthropic directly, and he needs to know what to change before sending his warehouse-report instructions.

On Claude Platform on AWS, a Skill (files in one top-level directory with SKILL.md at its root) is created with a multipart POST to a regional host:

```bash
curl https://aws-external-anthropic.$AWS_REGION.api.aws/v1/skills \
    -H 'Content-Type: multipart/form-data' \
    -H 'anthropic-version: 2026-10-21' \
    -H "Authorization: Bearer $ANTHROPIC_AWS_API_KEY" \
    -H "anthropic-workspace-id: $ANTHROPIC_AWS_WORKSPACE_ID" \
    -F 'files[]=@/path/to/file'
```

Three things differ from the `api.anthropic.com` command. The host contains `$AWS_REGION`, the bearer token is `$ANTHROPIC_AWS_API_KEY`, and an `anthropic-workspace-id` header carries `$ANTHROPIC_AWS_WORKSPACE_ID`. The `/v1/skills` path, the `anthropic-version` value and the `files[]` upload stay the same.